**How far an `ant apply` plan reaches**

An `ant apply` plan, the list of changes the Anthropic CLI (2.18.0 or later) prints before syncing Claude Managed Agents files, draws on three groups. The first is the files named in the command. The second is whatever those files reference, applied in dependency order with IDs filled in. The third is everything already tracked in `claude-lock.json`, the file that records each resource's ID. A coding agent that sees the plan create or change something it did not write should stop and ask the user.